A release-notes generator built on the Claude Agent SDK resumes a saved conversation in a CI job and gets a 403 error. The conversation came from one organization, while the runner still has a key from a different one. In the Claude Agent SDK and Claude Code, continuing another organization's conversation can fail this way on any model.

Fix it in order. Begin by unsetting every key or token that belongs to another organization, because it can override your other credentials. Then supply a credential from the organization the conversation came from:

- In a workload, such as this CI job or a server, use that organization's Workload Identity Federation settings.
- On your own machine, sign in to that organization.
- With neither sign-in nor federation settings for it, use one of its Developer API keys.